The `/init` command in Claude Code is not limited to projects that lack a CLAUDE.md, the configuration file holding Claude's project context. When it runs on a project that already has one, Claude reviews the current file and suggests improvements based on what it learns from exploring the codebase. Anthropic describes this use in its November 2025 guide to CLAUDE.md files.